The Novu plugin in the Claude marketplace includes skills for several parts of building multi-channel notifications with Novu. They cover designing notification workflows, authoring the content of workflow steps in the Dashboard, and triggering notifications. Further skills handle managing subscribers and their preferences, and adding Novu's in-app Inbox.